**A thick technical standard that gets consulted again and again**

Two traits of such a file matter when sending it to Claude: its size and its reuse. For size, break the document into sections when needed; many small-font pages, complex tables or heavy graphics can use up the context window while the page count is still under the limit. For reuse, cache the content to improve performance on repeat analysis. The Claude API's PDF best practices list these as splitting large PDFs into chunks and enabling prompt caching.